A draw call made too soon after camera mode starts can fail silently in a Zoom app, and the cause is the browser underneath. Immersive mode in the Zoom Apps Layers API uses a standard WebView, but camera mode uses a browser that takes time to initialize: CEF, the Chromium Embedded Framework. The partner-built Zoom plugin's camera mode example marks this race condition as critical and handles it by retrying with exponential backoff:

```javascript
async function drawWithRetry(drawFn, maxRetries = 5) {
  for (let i = 0; i < maxRetries; i++) {
    try {
      await drawFn();
      return; // Success
    } catch (error) {
      if (i === maxRetries - 1) throw error;
      await new Promise(r => setTimeout(r, 200 * Math.pow(2, i)));
    }
  }
}
```